The task-management skill of Anthropic's productivity plugin includes a first-run setup for a visual dashboard that manages tasks and memory. On the first interaction with tasks, Claude is told to check the current working directory for `dashboard.html`. If the file is absent, Claude copies it into that directory from this path:

```
${CLAUDE_PLUGIN_ROOT}/skills/dashboard.html
```

The final step is to inform the user with the message: "I've added the dashboard. Run `/productivity:start` to set up the full system."